**Test from your listing: setup, result, retry**

The test from your listing checks beta connector sign-up as real users meet it. It takes a Claude account on a Free, Pro, Max, or Ultra plan with neither the connector nor an account in your product, and a browser logged out of your product. Add the connector and click **Continue with Claude**; the pages should match the test page's. On failure, ask Anthropic support to turn off the dialog box while you fix it. To rerun as a new user, remove the connector from Claude, delete the test account in your product, and log out.